**Software update terms in the April 15, 2024 revision**

The software update terms in Anthropic's Consumer Terms of Service were clarified in the revision that took effect on April 15, 2024. Among the points made clearer, Anthropic stated that it may offer automatic updates to its software. The reason it gave was to ensure that users have access to the latest version. The wording was "may offer," which describes something Anthropic can do.